A team that wants to combine agent patterns might place parallel analyses beneath a supervisor, let a linear process choose its next agent from intermediate results, or have a simple agent escalate its edge cases. Each of these three combinations has a name in Anthropic's Building Effective AI Agents guide, which presents them as common hybrid patterns. In the same order, they are hierarchical systems with parallel processing, sequential workflows with dynamic routing, and single agents with multi-agent escalation.